A support team spends hours working in an old desktop application, and their manager, Carla, asks IT whether Claude could operate it on their computers, for her team only.

The matching feature on her Enterprise plan is Computer use (beta), which lets Claude use a user's computer through Claude Desktop. The organization setting sits in Organization settings > Capabilities and is off by default. It is rolling out to organizations gradually, so Carla's company may not have it yet.

To grant it to the support team, an admin turns on Computer use for their role in Organization settings > Roles > Capabilities. That grant alone isn't enough. Members also need Chat and Cowork unified, the capability for the new unified Claude experience, though it may come from the same role or from another one they hold.